**Task budgets: scope, purpose, strength**

Task budgets are a Claude Platform feature meant for long agentic tasks. Their scope is the full agentic loop, so the token amount given to Claude spans all of its steps together. Their purpose is to help the model self-regulate as the work proceeds. The budget is advisory in strength: it serves as guidance for Claude to take into account.